An operations engineer at a logistics firm worries that if he throws away the container an agent ran in, everything the agent learned about his team's habits goes with it. In the docker-memory demo from Anthropic's claude-quickstarts repository, that loss does not happen, because the server keeps the memories and the containers are disposable.

Each container has a short life with four steps. It downloads the session's memory store to `/mnt/memory/<store-slug>`, it serves the agent's tools, it syncs memory edits back to the server while the session runs, and then it exits. For the demo's own store, the path is `/mnt/memory/user-preferences`. Since the edits have gone back to the server, the engineer can let the container disappear after every session, and the next session's container starts by downloading the store again.